**How does code hosted on GitHub reach a Claude agent's session? (Managed Agents, Ruby)**

It gets there by being mounted. Claude Managed Agents treats a repository as one of the resources attached to a session, so a Ruby developer describes the repository while creating the session. The description is a hash in the `resources:` array handed to `client.beta.sessions.create`, and the key that identifies it as a GitHub repository is `type: "github_repository"`.

```ruby
repo = {
  type: "github_repository",
  url: "https://github.com/org/repo",
  mount_path: "/workspace/repo",
  authorization_token: "ghp_your_github_token"
}

session = client.beta.sessions.create(
  agent: agent.id,
  environment_id: environment.id,
  async_tools: {type: "enabled"},
  vault_ids: [vault.id],
  resources: [repo]
)
```